Porting body-streaming code from the sync client to the async client of the Anthropic Python SDK involves three edits. The `with` statement becomes `async with`. A `for` loop over `.iter_lines()`, `.iter_text()`, or `.iter_bytes()` becomes `async for`. Calls to `.parse()`, `.json()`, `.text()`, or `.read()` gain an `await`. These are the async rules for `.with_streaming_response`, the property for reading a Claude API response's HTTP body yourself.

```python
async def main() -> None:
    async with client.messages.with_streaming_response.create(
        max_tokens=1024,
        messages=[{"role": "user", "content": "Tell me a fact"}],
        model="claude-opus-5-6",
    ) as response:
        message = await response.parse()
        print(message.content)
```